**`client.messages.stream()`**

`client.messages.stream()` is the simplified streaming interface in the Python SDK for Claude. It extracts just the text content of a response, so the application does not have to parse stream events manually. It is used in a `with` block, and the text chunks come from iterating over `stream.text_stream`. Here `client` is the SDK client, `model` the Claude model and `messages` the conversation:

```python
with client.messages.stream(
    model=model,
    max_tokens=1000,
    messages=messages
) as stream:
    for text in stream.text_stream:
        print(text, end="")
```